**I thought the Claude Tag API only stored header tokens and passwords on a Bundle. What do I do with services that authenticate using a private key?**

It handles those as well, with two credential types. If you hold the key file of a Google Cloud service account, choose `gcp_service_account_key`. If you hold a private key for the OAuth 2.0 JSON Web Token (JWT) bearer flow, choose `oauth2_jwt_bearer`.

They sit alongside `bearer` (an API key or token in an HTTP header) and `basic` (a username and password), and you pick among the four by the secret you have. Once the Bundle is attached to a Slack channel or workspace, Claude can use the credential there. The Claude Tag API is in beta and limited to Claude Enterprise organizations.